Claude Consumption Units (CCUs) measure what an organization has used on Claude Platform on AWS; they are not credits bought ahead of time. No CCU balance exists, and no CCU commitment is made. Billing runs through AWS Marketplace, where usage denominated in CCUs is metered hourly and then invoiced monthly in arrears, meaning after the fact, on the organization's AWS bill.